**Self-test: speeding up Claude Opus 5.5 agents**

"The changes" below are a sentence telling the agent that time matters and a clock like `[elapsed 252s]` added before every request. Results come from Anthropic's Claude API runs on DRACO (deep research), Humanity's Last Exam (HLE) and an internal physics set. "Typical" means the median over tasks.

**1. For a single agent, which saved more time and cost: the changes, or moving from `medium` to `low` effort?**

Moving to `low`. Typical-task time fell 84% on DRACO, 30% on HLE and 47% on physics. The score loss was larger too: 13.3, 3.4 and 14.0 points.

**2. What does an agent gain by staying at `medium` with the changes instead of `low`?**

It scored higher by 9.2 points on DRACO, 2.5 on HLE and 11.0 on physics, while the typical task ran longer by a factor of 1.2 to 3.2.

**3. True or false: the changes did no harm to the single agent's HLE score.**

Not established. The Claude Opus 5 judge found no clear change (0.9 points lower, 95% interval 2.5 lower to 0.7 higher), but Claude Opus 4.6 as second grader found 1.9 points lower. The typical question took 14% less time at 9% lower cost.

**4. Did a lead-and-helpers team benefit on DRACO?**

Yes: 17% less time and 20% lower cost on the typical task, for 1.6 points (95% interval 0.3 to 2.8 lower). Before the changes, the team already took about half the single agent's time and scored 3.3 points lower.

**5. And the team on HLE?**

Typical-question time moved by 3% or less, with no clear score change. The single agent's average time, by contrast, fell 43% and its average cost 37%, because a few very long questions were cut short.